On a Thursday afternoon, an analyst named Joy finds her Claude requests refused. She calls a friend in another organization funded from the same pool of credit, and his requests are working normally. She wants to know whether the agency is out of money.

In Claude for Government, two different events can stop usage on self-managed seat tiers, and they differ in reach. When one organization hits its spend cap, a limit on its spending in a 5-hour or 7-day window, other organizations on the same billing account are unaffected. When the billing account itself runs out of balance, usage on self-managed tiers stops in every organization on it. If both Joy and her friend are on self-managed tiers, his working requests point to her organization's cap. It lifts when the window resets or a tenant administrator raises or clears it.